Running on Claude Code doesn't mean that a session gets the organization's server-managed settings. The agentic-work tab in the Claude Desktop app is built so that those settings from the claude.ai admin console aren't delivered to it. A model allowlist defined there can still have an effect, because claude.ai itself is able to apply the `availableModels` list to that tab, depending on the plan: it does so for a non-empty list on Team plans and ended the practice for Enterprise plans on November 30, 2026. The tab is named Cowork.